**Seeing how a published connector is doing**

Authors of a remote MCP server or MCP App may want to know whether the server is healthy and how it is being used once it is listed for Claude users. Publishing in the Connectors Directory provides this information in the form of server health and usage metrics. They come after publication, so a connector first goes through submission at claude.ai/directory/manage, approval by Anthropic, and the **Publish** step.